**Selecting or grouping context usage rows (TypeScript Agent SDK)**

Code that reads the `categories` token totals from `getContextUsage()` in the TypeScript Agent SDK usually needs either a single row or a group of similar rows. Grouping is done with `kind`, whose values are `"used"`, `"free"`, `"buffer"` and `"deferred"`. Singling out one row is the job of `id`, an identifier such as `mcp_instructions` that is available from Agent SDK v0.3.304. The installed type definitions may not cover every identifier, because a newer Claude Code version can send others. Treat an unknown `id` as if the row had none.